Before changing where his workspace's model requests are served by default, an administrator named Sunil assumes that the long data-cleanup jobs started yesterday will carry on as they began. For agents that specify no geography, the assumption is wrong. In Claude Managed Agents, when an agent has no `inference_geo` set, each request resolves to the workspace's `default_inference_geo` at serving time. The value isn't fixed when the session starts, so a later change to the default reaches sessions that are already running.

An agent that shouldn't follow the default needs a pin, set through the `model` argument of `client.beta.agents.create` in the Python SDK:

```python
model={"id": "claude-sonnet-5-5", "inference_geo": "us"}
```

The pin accepts `"global"` or `"us"`, within the workspace's `allowed_inference_geos`. An agent created with a plain `model="claude-sonnet-5-5"` has no pin and follows the workspace default request by request.